Launch graphics are easier to check when every quote is traceable and every gap is visible. To get that from Claude Design, spell it out in the message. After listing the artboards you need, point to the approved material, for example: "Use the quote and numbers marked approved in q2-customer-story.docx and the product line from approved-lines.md word for word. Cite the paragraph or line each one came from." Then have Claude list its assumptions and any words it wrote itself, and have it mark missing content on the artboard while leaving that space blank.